Recording a skill lets a user demonstrate a task and have Claude build the skill from what it observes, as an alternative to writing it by hand. The user sends Claude a video of their screen, clicks, typing, and voice, and Claude proposes a skill to review before it is saved. The feature exists only in Cowork in Claude for Mac, on the Pro, Max, Ultra, and Team plans. It isn't available in chat, on Windows, or on the Free and Enterprise plans.